**Q: Division of labor when a customer holds the bucket under EFS: who creates what, us or them?**

The work splits between your platform organization and your customer. With Enterprise Frontier Safeguards (EFS) on Claude Platform, you register the customer's bucket, which can be Amazon S3 or Google Cloud Storage. The customer creates the bucket itself, along with any key. You then link a workspace to that customer.

Your side is therefore registration and workspace linking, and their side is creating the bucket and key. Set the customer's user profile when you connect the bucket. It can't be added later, and without it other customers' data can end up in the bucket.